**Could I branch on HTTP status alone to spot a vanished message thread, and what do I send afterwards?**

Status narrows it down well. Of the five error codes for message threads (Claude Messages API beta, header `message-threads-2026-08-12`), only `thread_not_found` comes with a 404; the other four are 400s. The code itself is in `error.details.error_code`, and the response doesn't say why the thread couldn't be continued. Expiry 5 minutes after the last request is one cause among several.

The remedy is a replay: resend the whole conversation from your own copy, with `system` and `tools`, in a new request that has this field:

```json
"thread": {"type": "create"}
```

Continue from the new response's `id` after that.